**How to ask the Operations plugin to improve a slow process**

The `process-optimization` skill analyzes a business process that already exists and recommends ways to improve it. It belongs to the Operations plugin in Anthropic's anthropics/knowledge-work-plugins repository on GitHub. These steps show how to put it to use.

**1. Install the plugin.** The Operations plugin is designed primarily for Cowork, Anthropic's agentic desktop application, and it works in Claude Code as well. The plugin's README gives these installation commands:

```bash
claude plugin marketplace add anthropics/knowledge-work-plugins
claude plugin install operations@knowledge-work-plugins
```

**2. State the problem in ordinary language.** The skill's description lists five trigger phrases: "this process is slow", "how can we improve", "streamline this workflow", "too many steps" and "bottleneck". The exact wording is not required, because the description also covers the case where a user describes an inefficient process that they want to fix.

**3. Expect a four-part analysis.** The skill's framework has Claude map the current state, then identify waste, then design the future state, and finally measure impact.

**4. Check the deliverable.** The skill tells Claude to produce a before/after comparison of the process. That comparison should come with three things: specific improvement recommendations, the estimated impact, and an implementation plan. A reply that shows the old and new process but lacks a plan for implementing the changes is missing part of the output that the skill specifies.